Nadia, an engineer learning on weekends, has finished wiring up the Python project in the Claude Academy course "Building with the Claude API". She wants one question to type that proves the whole chain works, and she wants to know what a correct answer looks like.

The project's Model Context Protocol (MCP) server offers two tools, `read_doc_contents` and `edit_document`. Nadia runs the main application and asks, "What is the contents of the report.pdf document?" Her code has fetched the tools through the MCP client, the component that communicates with the server, and sends them to Claude with the question. Claude chooses `read_doc_contents`, the application executes it through the MCP client, and the result returns to Claude. The reply should contain information about the 20m condenser tower document that was set up in the server.